**Planning example: moderating 250,000 forum posts with Claude**

A community site wants to label a backlog of 250,000 posts. Each prompt consists of the same long set of community rules followed by one post, and nobody needs the labels right away. That profile suits the Message Batches API, which processes Messages requests asynchronously at half the standard API price.

**Step 1: check the platform.** The team calls Claude through Claude Platform on AWS. Batch processing for the Messages API is available there with all models, as it is on the Claude API and on Claude Models on Google Cloud (Anthropic managed).

**Step 2: pick the model on merit.** Batch support places no limit on the choice, because every Claude model offers batch processing. The team tries a sample on `claude-haiku-5-5` and `claude-sonnet-5-5`, then keeps whichever labels its posts well enough. It also dry runs one request shape on the Messages API to catch validation errors early.

**Step 3: split the backlog.** One batch holds at most 100,000 requests or 256 MB, whichever limit is reached first. The job needs at least three batches, and more if the repeated rules push a batch past the size limit. Each request gets a unique `custom_id` derived from the post, since result order is not guaranteed.

**Step 4: cache the rules.** The community rules form a prompt prefix, the identical opening text shared by all requests. Prompt caching stores such a prefix for reuse, which can lower cost and latency across a batch. Hits are best-effort, because batch requests may run concurrently and in any order, so the team budgets for the 50 percent batch discount and treats caching savings as variable.